**Worked Example: An Overnight Price Change with Bulk Edit Listings for Etsy**

Suppose an Etsy seller wants to lower prices on a group of listings, have the new prices appear overnight, and keep a way back. Bulk Edit Listings for Etsy, a Claude marketplace plugin that edits many listings at once, covers each stage. Besides prices it handles tags, category, colour, occasion and shipping profile, and it shows every listing before and after a change.

**Setting the new prices.** The bulk-edit-prices skill offers two methods: a change by percentage, or one fixed price for all the chosen listings. This seller's items cost different amounts, so a percentage cut suits. The skill lays out a before and after table and includes an approval step. The same skill serves a seller who wants to raise or set prices.

**Choosing the moment.** Because the seller wants the change overnight, schedule-bulk-edit applies. It sets price, tag or attribute changes to go live on a chosen day and at a chosen time. If the seller has second thoughts before then, the skill can show what is planned and cancel it.

**Reversing it.** After the change is live, the seller might say "that was a mistake, go back." That request calls for undo-bulk-edit, which undoes the bulk edit and puts the old prices back. It restores old tags or materials too.